A warehouse inventory agent does background work that belongs to no particular employee. The MCP server it calls is protected by OAuth, so the developer has been borrowing a coworker's login and storing that person's token just to get through.

Vaults in Claude Managed Agents (beta) hold credentials that sessions reference by ID, and they offer an MCP credential type suited to this case: `wag`, the type for workload authorization grants. With `wag`, no token is stored. The agent calls the OAuth-protected MCP server as itself instead of as a user, which makes the borrowed login unnecessary. Like the other two MCP credential types, `mcp_oauth` and `static_bearer`, a `wag` credential is keyed by `mcp_server_url`, the address of the server that the agent connects to.